Constituent details, event records and donation insights are the three kinds of nonprofit information that a Blackbaud user can see in Claude's AI workspace with no programming, according to a plugin listing in the Claude marketplace on claude.com. That listing describes the information as surfaced securely and states that the user writes no code to reach it. It attributes this to the Blackbaud MCP server, which carries the user's nonprofit data into Claude.